**Worked example: three idle states in Claude Managed Agents**

An operator runs Managed Agents (beta, `managed-agents-2026-04-01`) on a self-hosted environment, where workers claim work items. The sessions are multiagent: a coordinator on the primary thread delegates to subagents in child threads, and dynamic workflows are on, so the agent can start a run with its own threads for work with many pieces. Three things look idle, and each calls for different handling.

The first is a session whose worker claimed a work item and failed it with a memory-store mount error. The session reports `idle`. The operator sends an interrupt from the Python SDK:

```python
client.beta.sessions.events.send(
    session.id, events=[{"type": "user.interrupt"}]
)
```

For this failure, the event puts the work back in the queue, and the next claim by a worker retries it.

The second is a child thread in another session that finished with `end_turn`. Interrupting it would accomplish nothing: against a thread idle with `end_turn` or `budget_reached`, the event is a no-op. Had the thread been terminated, naming it would return a 400. Because it is idle, the operator can archive it right away. The same would be true of a child waiting at `requires_action` on a pending tool call, whereas a running thread would need an interrupt first.

The third is an idle thread that belongs to a workflow run still in progress. Idleness is not sufficient here. As long as the run is open, that thread cannot be archived, so the operator leaves it in place.